An enrollment link connects an end customer of your Claude-based platform to the Anthropic programs their organization is approved for. You generate it for the customer's user profile, which is the record whose ID you send on their requests, and you hand it over. The customer follows it to the Verification Portal, where organizations apply to programs, and links the user profile to their own Anthropic organization. Some cloud platforms add a step for you: linking your cloud accounts.